After reading that Claude's desktop app can deliver more frequent builds, a podcast producer decides to try them but doesn't know where the option is.

The option is the release channel setting in Claude Desktop. A release channel decides which builds the app receives: Stable is the default, and Latest gets fixes and improvements sooner. To switch, the producer opens the desktop app's settings, goes to the System page, opens the Release channel menu and selects Latest, which then appears checked.

Anthropic described this in the Claude changelog on November 17, 2026, noting that Latest builds can be less reliable. The switch works in Claude for Mac and Claude for Windows, but Latest isn't available on Microsoft Store installs or on computers where IT has set a Claude policy.